**Q: I'm new to this. If the company I'm writing up is private, does the initiating-coverage template have a place for its funding rounds?**

It does. For private companies, the report template of the initiating-coverage skill in Anthropic's anthropics/financial-services repository includes a part titled Fundraising & Valuation. A fundraising history table records the round, date, amount, valuation and lead investor or investors for Seed, Series A, Series B and any later rounds. Next comes a valuation evolution chart that shows how the valuation progressed over time. The part closes with three current valuation metrics: the latest valuation, the implied valuation multiple, and a comparison to public peers.